**I have `"autoCompactEnabled": true` in my Claude Code settings, so that overrides `DISABLE_AUTO_COMPACT` in my shell, correct?**

It doesn't. The `DISABLE_AUTO_COMPACT` environment variable switches off automatic conversation compaction for a single Claude Code session, and `autoCompactEnabled` being `true` won't bring it back for that session.

The rule works in both directions. If the setting is `false`, the environment variable can't re-enable auto-compact either. Whichever of the two turns the feature off wins, so auto-compact runs only when neither of them disables it. To get automatic compaction back, find the one that is disabling it, the variable or the setting, and change that one.